**`notifications/tasks/created` in MCP SEP-1686**

`notifications/tasks/created` is sent by a receiver, the party handling a task-augmented request, when it creates a task. It signals that the task is ready for polling. Requestors can then start checking status without the race condition in which the task might not yet exist on the receiver. The notification is defined in SEP-1686 (Tasks), a Model Context Protocol proposal created 2025-10-20 and preserved as a historical record of the experimental tasks feature in the `2025-11-25` specification.